**I have a spreadsheet of names and need their chats. Where do I start?**

*Our eDiscovery list lives outside Claude, with names and emails only. How do I get from there to chat and project data?*

Begin with the directory. A typical eDiscovery flow with the Compliance API has three steps:

1. List users for one or more organizations with `GET /v1/compliance/organizations/{org_uuid}/users`, which requires `read:compliance_user_data`.
2. Filter those records against your own external list. Each record includes `full_name` and `email`.
3. Feed the resulting `user_...` IDs into chat and project queries, for example the `user_ids[]` filter on chats and messages retrieval.

Only active members appear in the users list, so people already removed from the organization won't match in step 2.